Expect a new connector URL after you rename a route on a Claude Enterprise MCP tunnel, because the URL follows the route's name. One failure forces such a rename: the proxy repeats `tls handshake failed` on each request, and the name includes a character that a wildcard certificate doesn't cover. Rename the route using hyphens, apply the change, and finally add the connector at its new address. The character at fault is the underscore.